A lasting change to a price and a promotional discount have separate limits in the merchant agent of Anthropic's commerce-agents repository, and the pricing-promotions skill instructs Claude to tell the operator those limits before offering any number. The size of a permanent move is limited by `max_price_delta_pct`. A promotion's depth has its own ceiling, `max_promotion_discount_pct`.